The `--permission-mode` flag, along with `--dangerously-skip-permissions`, ranks first when Claude Code picks the permission mode for a new terminal session. The full order is:

1. `--permission-mode` or `--dangerously-skip-permissions`
2. `permissions.defaultMode` in a settings file
3. The built-in default

Claude Code uses the first entry that applies. Conversations that the VS Code extension starts don't use this order, because the extension has its own list.